**Seeing each tool call a managed agent session makes (Python)**

Sometimes you want every tool call of a session in a self-hosted environment to pass through your own loop, for example to print whether it failed. The Anthropic Python SDK has an async-only beta iterator for this: it finds the tool matching each pending call, executes it, posts the result back, and gives you a `DispatchedToolCall`. That iterator is the session tool runner, `client.beta.sessions.events.tool_runner(...)`. Heartbeats for the work item are not part of its job, so if you want them sent for you, use the worker from `client.beta.environments.work.worker(...)`.